**`/etc/mcp-gateway/config.yaml` and `gateway.config.*`**

`/etc/mcp-gateway/config.yaml` is the file from which the MCP tunnel proxy loads its settings in a Compose deployment. The proxy is the component that forwards incoming requests to upstream MCP servers in MCP tunnels on Claude Platform (research preview). Under Helm, the source of the same settings is a rendered ConfigMap, which is populated from `gateway.config.*`. Fields such as `listen_addr`, `routes` and `log_level` arrive through whichever of the two matches the deployment method.